A few seconds pass after a turn ends before files written by a Claude Managed Agents agent become visible in the file listing, according to AGENTS.md in Anthropic's "Ship Your First Managed Agent" workshop. The listing call is scoped to the session, `files.list(scope_id=session_id)`, and the files that appear there are those the agent wrote under `/mnt/session/outputs/`.